Unsanctioned AI use can be hard for a security team to see when employees run agents and connect MCPs, or Model Context Protocol integrations, on their own. One Claude-powered platform says it detects this use continuously, at the level of a single MCP or tool call, and with full attribution to users. The platform is Runlayer, and it calls the feature Shadow AI Discovery.